**`SubscriptionsListenRequest` over STDIO**

`SubscriptionsListenRequest` (method `subscriptions/listen`) opens a notification subscription in the Model Context Protocol design of SEP-2575, created 2025-06-18. A STDIO client may send it at any time, and the server MUST answer with a `SubscriptionsAcknowledgedNotification`. Later notifications travel on the bidirectional STDIO channel, each tagged with the subscription's request ID. If the connection is terminated, for example because the server crashes and restarts, the client MUST send `SubscriptionsListenRequest` again to re-establish its subscriptions. SEP-2575 is Final and preserved as a historical record, and the current MCP specification is authoritative.